**How is the labor split between the server and the workers in self-hosted Claude Managed Agents?**

The server handles the API, the loop, and the storage, and the workers run the shell and file tools. In detail, the server (`cma-server`) serves the API, runs the agent loop, and stores agents, sessions, and each session's history. Whenever the agent needs the model, the server calls your inference provider.

An agent's shell and file tools never run on the server. Workers take work from the server and run those tools in your sandboxes, the containers, VMs, or other isolated workspaces that you host. A worker comes in one of two forms: an `ant beta:worker` command or an SDK worker. Dynamic workflow scripts are a separate matter, because they do run in the server's own process.